Claude for Intune, Anthropic's separate Claude app for iPhone and iPad, can be protected by an organization's IT team with two Microsoft controls. One is Microsoft Entra Conditional Access, and the other is Intune app-protection policies. According to Anthropic's changelog entry of October 5, 2026, the IT team can apply this protection whether the device belongs to the company or to an employee.